**The keys endpoint hands back an `origin`. Handy, since I can just match checkpoints against that, right?**

No, that field is informational only. `GET /v1/compliance/transparency_log/keys` returns the verifier key set of the Access Transparency transparency log (beta) as JSON:

```bash
curl --fail-with-body -sS \
  "https://api.anthropic.com/v1/compliance/transparency_log/keys" \
  -H "x-api-key: $ANTHROPIC_COMPLIANCE_ACCESS_KEY" \
  -H "anthropic-version: 2026-10-21"
```

The object holds `type` (always `transparency_log_keys`), `origin` and `log_keys`. The origin is the string that names your organization's log, and you should build it yourself as `axt.anthropic.com/<organization UUID>`, taking the UUID from the Organization page in the Claude Console. Compare each checkpoint's origin line with that string, not with a value from the API that you are verifying.